A warehouse-inventory chatbot ships in two editions, one calling the Claude API and one calling Amazon Bedrock. Within a single chat it may go from Claude Haiku 5.5 to Claude Opus 5.5 and then to Claude Sonnet 5.5. The developer started two compatibility lists, one per platform, and compares only the latest model with the next one.

One list is enough. Under preserved thinking, which determines whether a model can use thinking blocks (earlier reasoning) that are sent back, model switches work the same way on every platform.

Comparing only the latest model falls short, though. After several switches, each model whose blocks are in the history needs its own check against the destination. Claude Sonnet 5.5 reads the Claude Haiku 5.5 blocks but can't read the Claude Opus 5.5 blocks. The API drops the unreadable ones for that request, without an error and without billing them.